**I put `claude-sonnet-5-5` as the model on my Bedrock agent and got a 400. I tried adding `anthropic.` in front and it still failed. What am I missing?**

The geography prefix. For the `model` of an `anthropic_beta_bedrock_agent` resource in the Anthropic Terraform provider, Amazon Bedrock expects an inference profile ID and refuses three other forms with a 400 error. You hit two of them: a plain Claude model name (`claude-sonnet-5-5`) and an ID with no geography prefix (`anthropic.claude-sonnet-5-5`). The third is an inference profile ARN, so pasting an ARN won't help.

A full inference profile ID looks like this:

```terraform
model = { id = "us.anthropic.claude-sonnet-5-5" }
```

A prefix such as `us.`, `eu.` or `global.` determines where the model runs.